The Ngrok Agent Skills plugin in the Claude marketplace includes six skills. Their names are expose-localhost, ngrok-engine, ngrok-setup, ngrok-surfaces, provision-sandbox-access and receive-webhooks. Three of them begin with the prefix "ngrok-" (ngrok-engine, ngrok-setup and ngrok-surfaces). The other three are named after the action they perform: exposing a local service, provisioning sandbox access and receiving webhooks.